**`authToken` as the gateway credential in PHP**

`authToken` holds the gateway's token when a PHP application reaches the Claude API through a gateway and must also supply an API key for the API behind it. In the Anthropic PHP SDK release for API version `2026-10-21`, `apiKey` can't be passed beside it, so the key goes into an `X-Api-Key` header that a middleware adds.

```php
$client = new Client(authToken: $token);
```

Have the gateway remove its `Authorization` header before it forwards the request. The Claude API expects one credential for each request.